A backend developer at a shipping company spent an afternoon on a failing test. The error message pointed to a symptom, and once she found the cause, the repair took a few minutes. She wonders whether that imbalance is normal.

Anthropic's article "Fix software bugs faster with Claude," published on October 28, 2025, says it is. The article argues that the hardest part of debugging is usually understanding why the code broke, not fixing the bug itself. The cause may trace back to code from three sprints ago, or hide in a forgotten dependency.

The article covers two tools for analyzing errors, tracing root causes and implementing fixes faster. Claude.ai is a free web interface where she can paste a stack trace. Claude Code is a command line tool for agentic coding that works through multi-step investigations across files.